Claude Code Action's external contributor review example, in the solutions guide `docs/solutions.md`, uses a prompt that requests a comprehensive review on five points. It also sets the tone and format of the feedback. The guide's expected output is a detailed review that helps new contributors understand project standards. Pull requests from forks are not reviewed by the workflow as written.

```
Please provide a comprehensive review focusing on:
- Compliance with project coding standards
- Proper test coverage (unit and integration)
- Documentation for new features
- Potential breaking changes
- License header requirements

Be welcoming but thorough in your review. Use inline comments for code-specific feedback.
```